**No answer in time, so no resend**

A refresh that reached `auth.claude.com` and produced no answer before your deadline might still be running. For Linked billing in the Claude Platform OAuth beta, this read timeout rules out sending the refresh token again: halt refreshes for the customer and have them linked anew. The same ending applies when a lost answer can't be recovered, for instance when the single immediate retry was too late to send, went unanswered, or returned something other than tokens. Only a retry that yields new tokens rescues the customer, and those tokens replace all earlier ones.